Last spring Olivia did contract work for a client on Amazon Bedrock and left the configuration on her laptop. She now has her own Pro plan and wants to watch a personal project build from the couch. Claude Code's Remote Control, which mirrors a local session to the Claude app or claude.ai/code, stops her with "Remote Control is only available when using Claude via api.anthropic.com".

The message names what routed the session away from the Anthropic API, for example `CLAUDE_CODE_USE_BEDROCK` or a custom `ANTHROPIC_BASE_URL`. Olivia's names the Bedrock variable. Because she has an eligible claude.ai login, three steps fix it. She unsets the named variable:

```bash
unset CLAUDE_CODE_USE_BEDROCK
```

Next she removes it from the `env` key in her Claude Code settings if she set it there. Then she restarts the session.